Retiring an old OpenTelemetry destination, or dropping a workspace from its coverage, affects how a Claude Console organization is monitored, so the Admin API treats it as a sensitive action. The usual route is a short-lived `org:admin` access token. If the automation can carry only an API key, a Console Admin API key is the wrong choice, since it has no user or service account and stays barred from these changes even under the API key exception. The working combination is the exception switched on, with its leaked-key risk, plus an organization-scoped personal key or service account key.